A ticketing platform for concerts runs servers in Osaka, Milan, Sydney and Canada's central region. Its engineer wants each deployment's Messages API calls on Claude in Amazon Bedrock routed among nearby regions, and needs to know which geography each one can use.

Inference profiles route across multiple regions within a geography. The four types are offered as follows:

- **US:** `ca-central-1`, `us-east-1`, `us-east-2`, `us-west-1`, `us-west-2`
- **EU:** `eu-central-1`, `eu-central-2`, `eu-north-1`, `eu-south-1`, `eu-south-2`, `eu-west-1`, `eu-west-2`, `eu-west-3`
- **JP:** `ap-northeast-1`, `ap-northeast-3`
- **AU:** `ap-southeast-2`, `ap-southeast-4`

Osaka (`ap-northeast-3`) uses JP, Milan (`eu-south-1`) uses EU and Sydney (`ap-southeast-2`) uses AU. Canada (Central), `ca-central-1`, lists the US type. Every region above offers the global endpoint as well.